**Q: I'm animating a product photo in QuickDesign and the item has to look exactly right. I suspect Sora 2 is the weaker choice for that. Am I correct?**

You are. In QuickDesign, Sora 2 Image-to-Video (`sora2-i2v`) takes a single `--image` only and has no `@Image1` or `@Image2` labels, the tags that tie parts of a prompt to specific reference images. Without them, the reference image serves as a hint and not as an anchor, and Sora 2 sometimes reinterprets small details such as shirt color or room props.

For that reason the QuickDesign skill, in the anthropics/claude-plugins-community repository, calls Sora 2 less reliable for product-fidelity work and recommends Seedance R2V (Seedance 2.0 reference-to-video) for products.